`/product-legal:matter-workspace` is a command in the product-legal plugin of Anthropic's `claude-for-legal` repository. Its argument hint is `<new | list | switch | close | none> [slug]`, where a slug is a matter's short name.

```
/product-legal:matter-workspace new <slug>
/product-legal:matter-workspace list
/product-legal:matter-workspace switch <slug>
/product-legal:matter-workspace close <slug>
/product-legal:matter-workspace none
```

The `new` subcommand creates a matter workspace with a short intake, and `list` shows matters with their status and an active flag. Running `switch` sets the active matter, `close` archives a matter, and `none` detaches from any active matter so that work happens at practice level only.